`/demand-draft`, the demand letter skill in Anthropic's litigation-legal plugin, runs an in-chat review before it creates any final file. It tells Claude to show the draft letter in the conversation as readable plain text, take the user's requested edits, and iterate. The final .docx is written to disk only once the user has approved the draft.